An agent's system prompt includes text about a memory store's contents whenever that store is attached, so that text should be written with the agent as its reader. It is free-form, limited to 1,024 characters, and appears as an empty string if it was never set. The Anthropic Terraform provider's `anthropic_beta_memory_store` data source exposes this text as the store's `description` attribute.